**`OfText` and the return values of a Go tool handler**

`OfText` is the field of `anthropic.BetaToolResultBlockParamContentUnion` that the documented handlers set to return text. In the Claude Go SDK's tool runner, a beta helper that executes tools, the handler is the function run for a tool call. It is given a `context.Context` and the typed input struct, and it returns the union together with an `error`. Numbers are formatted into a string first.

```go
func(ctx context.Context, input CalculateSumInput) (anthropic.BetaToolResultBlockParamContentUnion, error) {
	return anthropic.BetaToolResultBlockParamContentUnion{
		OfText: &anthropic.BetaTextBlockParam{Text: fmt.Sprintf("%d", input.A+input.B)},
	}, nil
}
```